**I'm drafting the rollout message for a connector we set up with Claude-issued auth. Should I tell everyone to expect a login page and an approval screen?**

Most won't see either. With Claude-issued auth, the beta Enterprise-managed auth option for Team and Enterprise plans, the connector is already connected the first time a user needs it, with no sign-in page and no consent screen. The exception is anyone whose Claude email doesn't match an account in the connected service. That person isn't connected automatically and gets the usual Connect prompt. Before you announce the connector, ask two or three users to confirm that it's connected and to run a real request.